Priya, a database administrator, has inherited the database behind her company's Claude apps gateway and is about to write a nightly cleanup job for its spending data.

The gateway already runs an hourly sweep that enforces retention windows. It keeps six spend-related tables:

- `spend` holds per-developer counters and `pooled_spend` (from v2.1.316) holds group spend against pooled budgets. Both follow `admin.spend_retention_months`, default 13.
- `admin_audit` holds the trail of cap changes and follows `admin.audit_retention_days`, default 365.
- `principal_emails` and `principal_groups` (from v2.1.317) contain PII and follow `admin.identity_retention_days`, default 90.
- `spend_limits` holds caps and pooled budgets, which stay until deleted via the API.

To keep data for a longer or shorter time, Priya changes those `admin` settings.